Bing Webmaster Tools - Automations.app is a plugin listed in the Claude marketplace, in the plugins area at claude.com/marketplace/plugins. Its listing gives it three jobs. The first is analyzing Bing search performance. The second is diagnosing index and crawl issues. The third is prioritizing fixes, which the listing groups into three kinds: sitemap fixes, backlink fixes and content fixes.